Up to about 1 MiB per item is available on request when tool data in a session needs to be read at greater length through Anthropic's Compliance API. Without that request, 10,000 bytes is the cap, so a 40,000-byte tool output arrives shortened. The limit is counted separately for every `tool_use` input and every `text` entry in a `tool_result`. This is the default truncation of session transcripts, and it covers local and remote sessions alike.